Has the method worked before? What is already known about the biological system? Which success rates and effect sizes can serve as benchmarks, and is the planned timeline realistic? A researcher weighing a project's risks searches the literature for answers to these questions at Literature Integration Point 2, the search step of Phase 3 (Risk Analysis, Skill 2) in the Skill 9 complete workflow of the scientific-problem-selection skill in Anthropic's Bio-Research plugin.